A brand-new housing has never run in the shop, so there is no process plan and no job history. The owner asks how anyone can put a low and a high on the machining time.

The quote-build skill in the Claude for Manufacturing plugin answers with rungs 3 and 4 of its hours ladder. Rung 3 is geometry-derived hours. Its range comes first from two methods bounding each other where both ran: the CAM path, which times toolpaths in Fusion, and the feature path, which calculates cut time from speeds and feeds. If only one ran, the range is the cutting data's own spread, where the table gives one. Failing that, it is a single point.

Rung 4, first principles, covers library feeds, a similar part's routing or the estimator's judgement. Its range is whatever the stated assumptions produce, and each assumption is named.